**Cost endpoint rows: inferring the payer under Linked billing**

The cost endpoint of the Usage and Cost Analytics API doesn't label who paid for a request, and the API offers neither a field nor a filter for it. Under Linked billing (Claude Platform OAuth, a Beta Service), the payer has to be inferred by comparing `amount`, your own cost, with `list_amount`, the list price. An `amount` of 0 next to a `list_amount` above 0 usually means that the customer paid for everything in the row. The pattern is usual and isn't guaranteed.